**My understanding is that the Email Campaigns - Automations.app plugin for Poptin wants my go-ahead before scheduling a campaign. Correct?**

Correct. The plugin's listing on the Claude marketplace says "schedule with explicit approval". It pairs that with other steps that come before delivery: checking sender readiness, personalizing safely, and sending a test. For measuring and improving campaigns, the listing says the plugin covers comparing campaign analytics and designing A/B tests, and it also covers using Poptin's documented REST API. These abilities are spread over 14 AI agent skills. Email Campaigns - Automations.app is instruction-only, so Poptin must be connected separately.